A Team or Enterprise member who picks the "Cowork" option to start a task will find that Claude's computer use (beta) doesn't function there. The place where it runs is the new Claude experience, the version that merges chat with Claude Cowork and that these plans get when **Chat and Cowork unified** is turned on. Even there, an owner has to enable computer use first, and organizations are receiving it gradually.